Which hosts Claude's tools can reach in Claude Desktop on 3P is decided by host name in `allowedEgressHosts`, whichever IP protocol the connection uses. An IPv6 address is not accepted there. Giving the workspace VM IPv6 connectivity adds no access control, so an administrator should check that the network's filtering of allowed hosts behaves as intended over IPv6. The key that this caution concerns is `workspaceVmIpv6Enabled`.